The `infringement-triage` skill in Anthropic's claude-for-legal ip-legal plugin handles an unconfigured practice profile by having Claude offer the user a choice. When the profile still contains `[PLACEHOLDER]`, Claude explains that the profile is how posture, jurisdictions and approval chain are tailored, then presents two options. The user can run `/ip-legal:cold-start-interview`, described as taking 2 minutes, to configure the profile, or can say "provisional" to run the triage against generic defaults.